A developer building a market-research tool wants one agent to break a request apart and hand pieces to helpers. Her first design ran each helper in a separate sandbox and copied downloaded files between them by hand, which was slow and easy to break.

A multiagent session in Claude Managed Agents (beta) removes that copying. In it, one agent acts as the coordinator, meaning that it delegates work to other agents, called subagents, inside a single session. Every agent in that session shares the same container and the same filesystem. A spreadsheet saved by one subagent is therefore on the disk that the coordinator and the other subagents see.

She turns this on by adding a `multiagent` block with `"type": "multiagent_20261001"` when creating the coordinator through `client.beta.agents.create` in the Python SDK, then creates one session for that agent.